**`requestState` on the retry after URL mode elicitation**

`requestState` is a value that a Model Context Protocol (MCP) server sends with an `InputRequiredResult` and that the client echoes when retrying the original request. After a URL mode elicitation, which sends the user to an external URL, the server uses the echoed `requestState`, or its own stored state, to determine whether the out-of-band interaction has completed. Under specification 2026-07-28 it then returns either the final result or another `InputRequiredResult`.